**Planning the columns of a status board**

Mei is designing an internal page that shows one card for each of her team's unattended agents. Before sketching it, she wants to know what information a single lookup can give her.

Get Deployment (`GET /v1/deployments/{deployment_id}`) in the Claude API's Managed Agents beta returns a deployment, which is a configured instance of an agent. Anthropic's example response contains these fields:

- Identity: `id` (such as `depl_011CZkZcDH3vPqd7xnEfwTai`), `type` (`"deployment"`), `name`, `description`, `metadata`
- State: `status` (such as `"active"`), `paused_reason`, `archived_at`, `created_at`, `updated_at`
- Setup: `agent`, `environment_id`, `vault_ids`, `initial_events`, `resources`, `schedule`, `budget`, `async_tools` (such as `{"type": "disabled"}`)

Mei picks `name`, `status` and `schedule` for the card. In the example, `paused_reason` and `archived_at` are `null`, so her page has to handle null values there.